`.withResponse()` returns both the parsed data and the raw `Response` when called on an `APIPromise`, the promise type that most Anthropic TypeScript SDK methods return.

```typescript
const { data: message, response: raw } = await client.messages
  .create({
    max_tokens: 1024,
    messages: [{ role: "user", content: "Hello, Claude" }],
    model: "claude-opus-5-6"
  })
  .withResponse();
console.log(raw.headers.get("X-My-Header"));
console.log(message.content);
```

The body is normally read and parsed before the method returns. With `stream: true` or a file download, `data` instead holds the unread stream or `Response`.